Whether a file needs converting before use with Claude API citations depends on whether it is already plain text. A Markdown (.md) or CSV (.csv) file is, and uploading it is possible as long as the content type is explicitly set to `text/plain`. A Word (.docx) or Excel (.xlsx) file isn't supported by the `document` block. Its contents must first be turned into plain text, which then goes directly into the message content of the request.